**Claude Tag transcripts don't expire, so is there any order I need to follow when disconnecting a Slack workspace?**

There is: export first, disconnect second. You're right that Claude Tag session transcripts have no default retention period, but four events delete them:

1. The channel is removed from Claude Tag (apart from what a channel removal leaves).
2. The channel is deleted in Slack.
3. The Slack workspace or Enterprise Grid is disconnected.
4. The Slack app is uninstalled from a workspace.

Claude Enterprise organizations retrieve these transcripts from the Compliance API's remote session endpoints, which stop returning a session after deletion and can't recover it. Pull any transcript you must keep before you remove a channel from Claude Tag or disconnect the workspace.